Claude has access to vast amounts of financial data once it is connected to multiple tools and sources. A prompt that lacks specific references may therefore return more data than needed or miss critical metrics. Clear direction, such as asking for revenue, operating margins and free cash flow from Daloopa for the last 12 quarters, helps Claude return what an investment memo requires, which saves time and improves accuracy. The workflow uses capabilities available to Claude Enterprise customers, and its connectors may require provider subscriptions or licenses.